If a `/math-proof:siege` run reaches for a bigger theorem and misses, it still needs a result to report. The math-proof plugin's skill provides one by keeping the previously proved goal and its certifying [AUDIT] lines valid in the ledger as ordinary entries, ready for the final document to present. That protection ends when the earlier proof fails a check by a verify query: the judge, which plans the rounds, may never leave such a PROVED [GOAL] line in force, so it retracts the line and chooses the goal anew. The plan brief sets these rules out as "What a raise leaves in place."